One MCP (Model Context Protocol) server might serve both direct Messages API requests and Managed Agents sessions, and its OpenTelemetry code can read trace context the same way for both. It takes the W3C `traceparent` from `params._meta` in requests like `tools/call`. The Claude API supplies that value if the request has a `traceparent` header or a telemetry destination receives its spans. This propagation covers servers attached through either connector: the Messages API's MCP connector and the Managed Agents MCP connector.